To define Novu notification workflows in code, the package to use is `@novu/framework`, and skills for doing so come with a Claude marketplace plugin. The same plugin also has skills for hooking a Novu managed agent up to a channel. That plugin is Novu, whose skills are aimed at building multi-channel notifications with Novu.